**Identity token option names, by Anthropic SDK language**

`identity_token_provider`, `identityTokenProvider`, `identityProvider`, `IdentityTokenProvider`, `option.WithFederationTokenProvider()`, `IdentityTokenConfig` and `.identity_token()` are seven names for one role. Each supplies the identity token that an Anthropic SDK exchanges in Workload Identity Federation (WIF) to authenticate to the Claude API.

| Option | SDK |
| --- | --- |
| `identity_token_provider` | Python |
| `identityTokenProvider` | TypeScript |
| `identityProvider` | PHP |
| `IdentityTokenProvider` | C# |
| `option.WithFederationTokenProvider()` | Go |
| `IdentityTokenConfig` | Java |
| `.identity_token()` | Rust |